Yuki, a data engineer at a hotel chain, is loading Claude's Google Drive connection and team events into a warehouse table. She started writing a separate schema for each event and wonders which columns can be shared.

The Google Drive integration and group activities returned by the Claude Compliance API at `GET /v1/compliance/activities` have a common set of fields. `actor` is required and takes one of several shapes, such as `APIActor`, `UserActor` or `UnauthenticatedUserActor`. `type` is optional and defaults to the activity name, for example `group_created` or `claude_gdrive_integration_updated`. `id` and `created_at` are optional strings. `organization_id` and `organization_uuid` are optional and may also be null.

Yuki defines these six as shared columns and marks only `actor` as mandatory among them. Fields particular to an activity, such as `group_id` or `integration_id`, go into additional columns chosen by `type`.